`cma-clean-workspaces` frees disk space in self-hosted Claude Managed Agents on Docker Compose by removing the volumes of sessions that are archived or past the idle limit. Their files are deleted permanently. Use it while the disk is low but not yet full. First copy needed files from finished or idle-expired sessions, archive finished sessions from your API client, and export a custom project name, if any, as `COMPOSE_PROJECT_NAME`. Then run this where `docker-compose.yml` is:

```bash
docker compose exec sandbox cma-clean-workspaces now
```

Pruning volumes is not a substitute, as it can delete files of live sessions.